**Do cells labeled as T cells, B cells or monocytes express their markers?**

One way to check scANVI's transferred labels is to measure known genes in the cells that received each label. T cells are checked with CD3D and CD3E, B cells with CD19 and MS4A1, and monocytes with CD14 and LYZ. The loop prints mean expression per gene, runs only when a type has at least one predicted cell, and ignores genes not in the query's `var_names`.

```python
for ct, genes in markers.items():
    ct_cells = adata_query[adata_query.obs['predicted_cell_type'] == ct]
    if len(ct_cells) > 0:
        for gene in genes:
            if gene in adata_query.var_names:
                expr = ct_cells[:, gene].X.mean()
                print(f"{ct} - {gene}: {expr:.3f}")
```

Here `markers` maps each type to its genes. The check is called marker validation in the scvi-tools label transfer reference of Anthropic's bio-research plugin.